To save setup time, the builder of an appointment-reminder writer plans to add one workspace for qualifying clients and leave everyone else where they started. On the Claude API, Claude Platform on AWS, and Claude Models on Google Cloud (Anthropic managed), each group gets its own workspace, created by an organization admin: one for end customers eligible for zero data retention (ZDR), and one for those who aren't. The Default Workspace suits neither group; on the Claude API, every user whose organization role allows API access can use it.

The admin then turns on 30-day retention for the ineligible customers' workspace. One warning applies: if the company's Business Associate Agreement (BAA) covers protected health information (PHI) only when ZDR is used, PHI must not go through the workspace with 30-day retention.